**Q: I ran `mcp dev mcp_server.py` and I was expecting a desktop window or something to pop up. Where is the inspector supposed to be?**

The MCP Inspector, the testing tool built into the Python MCP SDK, is a browser interface. When you run `mcp dev mcp_server.py`, it starts a development server and gives you a local URL, and you open that URL in your browser to reach the inspector. The address is typically on port 6277. Since that port is typical and not guaranteed, use the URL the command actually gives you. Once the page is open, you connect to your MCP server and begin testing its tools.